**Worked example: testing a Claude Code routine by hand, then attaching it to CI**

A developer uses Claude Code, Anthropic's agentic coding tool, through Claude Code on the web, where sessions run on Anthropic-managed cloud infrastructure at claude.ai/code. She has a routine there (a saved prompt with repositories and connectors) and its per-routine bearer token. She wants failed builds to start the routine through the experimental fire endpoint.

Her first call is from a terminal, with a sample alert as context:

```bash
curl -X POST https://api.anthropic.com/v1/claude_code/routines/$ROUTINE_ID/fire \
  -H "Authorization: Bearer $ROUTINE_TOKEN" \
  -H "anthropic-version: 2026-10-21" \
  -H "Content-Type: application/json" \
  -d '{"text": "Sentry alert SEN-4521 fired in prod. Stack trace attached."}'
```

The reply holds a session ID and URL for the new run. She sent no `anthropic-beta` header. The header `anthropic-beta: experimental-cc-routine-2026-04-01` is optional, and requests are accepted with it or without it.

Next she saves the fire URL and the token as the secrets `ROUTINE_FIRE_URL` and `ROUTINE_FIRE_TOKEN` and adds a GitHub Actions step:

```yaml
- if: failure()
  env:
    ROUTINE_FIRE_URL: ${{ secrets.ROUTINE_FIRE_URL }}
    ROUTINE_FIRE_TOKEN: ${{ secrets.ROUTINE_FIRE_TOKEN }}
  run: |
    curl -X POST "$ROUTINE_FIRE_URL" \
      -H "Authorization: Bearer $ROUTINE_FIRE_TOKEN" \
      -H "anthropic-version: 2026-10-21" \
      -H "Content-Type: application/json" \
      -d "{\"text\": \"CI failed: $GITHUB_WORKFLOW run $GITHUB_RUN_ID on $GITHUB_REF\"}"
```

The `if: failure()` condition triggers the routine on CI failure. The `env` block exposes the two secrets to the command, and the `text` value tells the routine which workflow, run ID, and ref failed.